# Questions and Answers: Starting the Claude Customer Support Agent and Choosing Its Model

**What is the Claude Customer Support Agent?**
It is a customer support chat interface that runs on Claude, retrieves knowledge from Amazon Bedrock Knowledge Bases and can be fully customized. Anthropic publishes it as a quickstart under `customer-support-agent` in the anthropics/claude-quickstarts GitHub repository.

**What does it take to see it running?**
Five steps are involved. A developer clones the repository, installs dependencies with `npm install`, sets the environment variables, launches the development server with `npm run dev` and visits http://localhost:3000.

**Which Claude model is selected at first?**
Claude Haiku 4.5 is the default, because the `selectedModel` state variable, which determines the current model, starts with that model's ID:

```typescript
const [selectedModel, setSelectedModel] = useState("claude-haiku-4-5-20251001");
```

**Is the app limited to that model?**
No, it supports multiple Claude models. The README's list also includes Claude Sonnet 4.6, whose ID is `claude-sonnet-4-6`.

**How does someone switch from one to the other?**
A dropdown component in the interface changes the value of `selectedModel`.

**Where are the available models defined?**
They live in the `models` array in `ChatArea.tsx`, where a developer can add more entries:

```typescript
const models: Model[] = [
  { id: "claude-haiku-4-5-20251001", name: "Claude Haiku 4.5" },
  { id: "claude-sonnet-4-6", name: "Claude Sonnet 4.6" },
  // Add more models as needed
];
```